A contractor named Yusuf works in six client repositories in a typical month. He has a few personal habits he wants Claude Code to respect in all of them, and he has been copying the same lines into each client's project. The clients' teams did not ask for his preferences, and keeping six copies aligned is tedious.

The user-level CLAUDE.md fits his case. CLAUDE.md files are Markdown files that give Claude Code persistent memory, and the user-level one lives in the user's configuration folder instead of in a project. It is just for that one user, and it applies across all of that user's projects, which makes it the place for personal preferences. Yusuf writes his habits there once and leaves each project-level CLAUDE.md, in the repository root, for what the client's team shares.